The `enforcement_status[]` filter changes how pages behave on the Claude API's beta endpoint `GET /v1/user_profiles`. With it set, a page can contain fewer profiles than `limit` (the maximum page size), or even none, while still including a `next_page` cursor. The reason is that the service examines only a bounded number of profiles per request. The listing is complete only when `next_page` is null, so keep requesting pages until that happens.